An accounts payable manager has two requests on a busy afternoon. She would like dozens of bills paired with dozens of crypto transfers in one go, and she would like an unpaid supplier to be sent its money.

Both are out of scope for the `tres-invoice-bill-matching` skill in the TRES Finance plugin for Claude Code, which tells Claude to redirect politely if asked for either. Bulk matching, meaning many-to-many, is not yet supported by the skill. Sending payments, through `sendBillPayment` or `sendInvoicePayment`, is treated as a separate workflow.

What the skill does handle is closing an open ERP invoice or bill against a blockchain transaction in the TRES ledger, with an optional sync to the ERP. It runs as a loop, so after each successful match the manager is asked whether to match another.